**Q: We run Claude Desktop through a gateway and never set anything about tool search, so it's off, right?**

Probably not anymore. Claude Desktop v18.57950.1 (2026-12-08) changed what happens when the managed configuration key `toolSearchEnabled` is unset: tool search turned on for most gateways. Leaving the key out of your configuration therefore no longer keeps the feature off on those gateways.

To keep tool search off, set `toolSearchEnabled` to `false` explicitly. If you are happy to have it on and your gateway is among those covered, you can leave the key unset. The new default applied to most gateways, not all of them, so an unset key alone does not tell you the state on every gateway.